**Setting or disabling the thinking budget in Claude Code**

For models not using adaptive reasoning, Claude Code's extended thinking budget defaults to one token less than the request's max output tokens, a ceiling tied to `CLAUDE_CODE_MAX_OUTPUT_TOKENS`. A fixed budget can be chosen with `MAX_THINKING_TOKENS`, and Claude Code keeps it between 1,024 and that ceiling. To switch thinking off altogether, use `0`, which works on the Anthropic API when the model permits thinking to be off:

```bash
export MAX_THINKING_TOKENS=0
claude
```